**Q: My integration test for a self-hosted Claude Managed Agents environment never finishes, because the Go poller keeps waiting after the last queued item. I thought a shorter `BlockMs` would end it.**

`BlockMs` won't end it. That option sets only how long a single poll waits, and the helper polls again automatically afterward. The option that you want is `Drain`, which controls whether the work poller stops polling once the queue is empty rather than waiting for new work.

In Go, `Drain` belongs to the poller created by `environments.NewWorkPoller()`. Python's `work.poller()` and TypeScript's `new WorkPoller()` both call it `drain`. With it turned on, your test handles what is queued and polling then ends. Managed Agents is in beta under the `managed-agents-2026-04-01` header.